Caching can help the API service behind a Claude support chatbot in two ways. Response times can improve, so customers get answers sooner, and the number of unnecessary API calls can drop. It is an optional characteristic of the HTTP service a developer creates by wrapping the chatbot's code, for example with Flask or FastAPI, and it sits beside Server-Sent Events (SSE) and context retention as something that service could offer.